A drop in scores does not end a new model's chances at a leading investment firm. The firm revises its instructions and its skills, the written methods Claude follows, then retests until the newcomer equals or beats the model before it. Where scores hold steady, the firm upgrades. The comparison uses the same scored tests, called evals, for both models. Anthropic's guide "The AI investment firm" titles this practice "switch to a new model once it matches the current one on evals."